**The three built-in single sign-on roles**

`admin`, `developer`, and `user` are the roles that a self-hosted Claude Managed Agents server can give to a caller who presents an OpenID Connect (OIDC) token. The server picks the role from the groups listed in that token, and if several roles match, the highest one applies. The shared server API key isn't retired by single sign-on. It remains an administrator credential with the same access as `admin`.